**Transcript: the first fallback in Safety Cases API troubleshooting**

The Transcript of a flagged message is the first thing to look for once the Safety Cases API won't return that message. This route is available only if the workspace has a Case bucket, because that bucket is where you search. To locate the Transcript, open the Safety Case file and read `transcripts[].object_key`. If the message turns out to have no Transcript, investigate with your own logs instead.